**I spotted `retrieve_metadata` in some SDK code that handles Claude files. I can't find an endpoint with that name. What does it map to, and can I get the file body out of its result?**

`retrieve_metadata` is the SDK's name for the GetFile operation of the Claude Files API, which over HTTP is `GET /v1/files/{file_id}`. The SDK method and the operation are named differently, which is why searching for a matching endpoint turns up nothing.

As the method name says, the result is metadata, meaning information about the file. The body is not what this call is for. Fetching the content is its own operation, DownloadFile, at `GET /v1/files/{file_id}/content`. Code that needs both the description and the content makes two requests with the same `file_id`.